**`api_key_id` and `service_account_id`**

`api_key_id` and `service_account_id` are sender identifiers in Safety Cases API (beta) message reads on Claude Platform. Each belongs to a different type of `actor`, the field where Anthropic records the sender of a flagged message. `api_key_id` comes in an `api_actor` and identifies the workspace key that sent the message. `service_account_id` comes in a `service_account_actor` and identifies the service account that sent it.